**Is there a Claude plugin for making HTML emails? I send a newsletter and sometimes a product launch note.**

Yes. Email Template Design – Automations.app is a plugin listed in the Claude marketplace, and its listing describes it as a way to build reusable, responsive HTML email templates. It names four kinds of message: newsletters, launches, ecommerce and transactional messages. Your newsletter and your launch note both fall within those. "Reusable" means that a template serves more than one send, and "responsive" means that the layout adapts to the size of the screen it is read on. The plugin's page has an "Add to Claude" link.